**Time limits in the `/setup-bedrock` wizard**

`/setup-bedrock` opens Claude Code's Amazon Bedrock setup wizard, which applies the same limit used for AWS credential chain resolution, 60 seconds by default. The limit covers each AWS call the wizard makes while verifying your credentials, and also the credential lookup before each model check. A check that exceeds it during credential verification fails with `Timed out after 60s waiting for AWS`. None of this applies when you authenticate with an Amazon Bedrock API key.